**What's the overlap between Amazon Bedrock and bedrock-runtime for Claude's refusal feature? I maintain a client library that targets both.**

Seven models have Messages API classifier refusals listed on both Amazon Bedrock and Amazon Bedrock (bedrock-runtime): Claude Fable 5.1, Claude Fable 5, Claude Mythos 5.1, Claude Opus 5.5, Claude Opus 5, Claude Sonnet 5.5 and Claude Haiku 5.5.

Amazon Bedrock's full list is those seven plus a single extra, Claude Mythos 5, which makes eight. For your library, the signal to look for is `stop_reason` set to `refusal`. It means that a safety classifier declined the request, and since the HTTP status is 200, error handlers and automatic retries don't catch it.